**How can I tell whether the CA in `data/` actually signed the server cert on my Docker Compose MCP tunnel (Claude Enterprise)?**

Run this with OpenSSL 3 from the install's deployment directory:

```bash
sudo openssl verify -no-CApath -no-CAstore -CAfile data/ca.crt data/tls.crt
```

Here `data/ca.crt` is the stored certificate authority (CA) certificate and `data/tls.crt` is the stored server certificate. The check opens the procedure for switching to a CA that setup added, and in that procedure you run it on the first host. An `OK` result lets you continue. If it prints anything else, halt the switch and leave all CAs unrevoked. A research preview tunnel can follow this procedure only on release 3.0.0 or later.